**Exercise with solution: complete the Messages API request**

You are logged in through `ant auth login`, part of the `ant` command-line tool for the Claude API, and you have no API key at hand. Fill the four gaps so that `curl` greets `claude-opus-5-6` with the text `hi` and allows up to 256 tokens in reply.

```bash
curl https://api.anthropic.com/v1/messages \
  -H "<gap 1: credential header>" \
  -H "<gap 2: version header>" \
  -H "<gap 3: body format header>" \
  -d '<gap 4: JSON body>'
```

**Solution**

```bash
curl https://api.anthropic.com/v1/messages \
  -H "Authorization: Bearer $(ant auth print-credentials --access-token)" \
  -H "anthropic-version: 2026-10-21" \
  -H "content-type: application/json" \
  -d '{
    "model": "claude-opus-5-6",
    "max_tokens": 256,
    "messages": [{"role": "user", "content": "hi"}]
  }'
```

**Gap 1.** The tempting wrong answer is `x-api-key`. That header accepts API keys only, and a login gives you an access token, which must be sent as a bearer token under `Authorization`. The `$(...)` part runs `ant` as the request is made, so the header holds the current token, refreshed if it had expired or was near expiry.

**Gaps 2 and 3.** The solution matches Anthropic's example request, which pairs the credential with `anthropic-version: 2026-10-21` and `content-type: application/json`. No fourth header is added for a key.

**Gap 4.** The body passed with `-d` has three fields. `model` names `claude-opus-5-6`, `max_tokens` is 256, and `messages` is an array with a single entry whose `role` is `user` and whose `content` is `"hi"`.

This answer applies on your own machine. In CI, authenticate with Workload Identity Federation.